A deployment pipeline for a veterinary-scheduling product lowers a Claude workspace's request cap, immediately lists the workspace's limits to confirm, and sometimes fails because the old number is still there.

The check is reading the wrong response. With the Rate Limits API, a workspace list request made right after an update may not show the update yet, but the reply to the update itself includes the changes. The pipeline can verify against that reply, as in this Python SDK code run with an Admin API key:

```python
client = anthropic.Anthropic()

entry = client.organization.workspaces.rate_limits.update(
    "rlt_01NwFawrTvAijwqn8AjKVBPS",
    workspace_id="wrkspc_01JwQvzr7rXLA5AGx3HKfFUJ",
    limits=[{"type": "requests_per_minute", "value": 800}],
)

for limit in entry.limits:
    print(f"{limit.type}: {limit.value}")
```

Enforcement is separate and begins within about an hour. Claude Platform on AWS doesn't offer setting workspace rate limits.